During a lunch rush, the menu helper on a food truck's ordering kiosk crashed. Its code covered every reason Claude might stop writing, yet had nothing for a request that was rate limited.

The Claude API separates the two. `stop_reason` is part of a successful response's body and explains why generation ended. A failed request returns a 4xx or 5xx HTTP status with error details, so checks on `stop_reason` do not cover it. In the Anthropic Python SDK, failures are caught as `anthropic.APIStatusError`:

```python
try:
    response = client.messages.create(
        model="claude-opus-5-6",
        max_tokens=1024,
        messages=[{"role": "user", "content": "Which tacos are spicy?"}],
    )
    if response.stop_reason == "max_tokens":
        print("Response was truncated")
except anthropic.APIStatusError as e:
    match e.status_code:
        case 429:
            print("Rate limit exceeded")
        case 500:
            print("Server error")
```

The `try` body deals with stop reasons, and the `except` branch deals with errors by status code.